Deciding the moment to execute a tool call matters on any Claude model, and the Claude API's warning on that timing binds Claude Sonnet 5.5 as much as a later model. The material around the warning is narrower. What it says about calls that don't match and about streamed strict calls fits only models later than Claude 5.5, which excludes Claude 5.5 and earlier and Claude Mythos Preview. Both topics, with the warning, belong to the guide on strict tool use (`strict: true` on tools).